# Design note: why a project's sandbox entry may not take effect in Claude Code

With Bash sandboxing, Claude Code has the operating system restrict where Claude's shell commands write and which hosts they reach. A sandbox setting gets its scope from the file that holds it. `~/.claude/settings.json` applies across projects, and `.claude/settings.local.json` applies to a single project. A team that relies on the single-project file should plan for three situations in which an entry doesn't produce the expected result.

**Managed settings.** Claude Code can ignore what `.claude/settings.local.json` says. Two examples are managed settings that set `allowManagedDomainsOnly` to `true` and managed settings that set `allowUnsandboxedCommands` to `false`. The managed `allowManagedDomainsOnly` setting can also refuse a host before the permission mode is consulted.

**The folder a session runs in.** A background session takes its settings from the folder where it runs, so the project file that matters is the one in that folder.

**Path deny rules.** Auto-allow approves most sandboxed Bash commands with no prompt, but an `allowRead` entry doesn't guarantee that approval. Suppose a path sits under a `Read` or `Edit` deny rule, such as `Read(~/.aws/**)`, and also appears in the `allowRead` list. Claude Code can still ask about or block some commands that name that path. The behavior requires Claude Code v2.1.345 or later, so check the installed version when comparing results between machines.